Alice has authorized Slack, and her OAuth tokens for `https://mcp.slack.com/mcp` need a place in Claude Managed Agents. That place is a credential inside a vault. The Go SDK (beta API) labels it "Alice's Slack" and carries the tokens in `anthropic.BetaManagedAgentsMCPOAuthCreateParams`, selected through the `OfMCPOAuth` variant of `Auth`. The call that saves it is `client.Beta.Vaults.Credentials.New`.

```go
credential, err := client.Beta.Vaults.Credentials.New(ctx, vault.ID, anthropic.BetaVaultCredentialNewParams{
    DisplayName: anthropic.String("Alice's Slack"),
    Auth: anthropic.BetaVaultCredentialNewParamsAuthUnion{
        OfMCPOAuth: &anthropic.BetaManagedAgentsMCPOAuthCreateParams{
            MCPServerURL: "https://mcp.slack.com/mcp",
            AccessToken:  "xoxp-...",
            ExpiresAt:    anthropic.Time(time.Date(2026, time.April, 15, 0, 0, 0, 0, time.UTC)),
            Refresh:      refresh, // anthropic.BetaManagedAgentsMCPOAuthRefreshParams
        },
    },
})
```